A sticky note on a monitor at a bike-share company reads "tokens URL? money URL?" The developer who wrote it maintains an older reporting job for the company's Claude Console organization and keeps forgetting which address returns what.

The job uses the legacy Usage and Cost API, which consists of two endpoints. Usage comes from `/v1/organizations/usage_report/messages`, and cost comes from `/v1/organizations/cost_report`. Each belongs to the Admin API, so each needs Admin API credentials. This request fetches a week of usage in daily buckets with an Admin API key:

```bash
curl "https://api.anthropic.com/v1/organizations/usage_report/messages?\
starting_at=2025-01-08T00:00:00Z&\
ending_at=2025-01-15T00:00:00Z&\
bucket_width=1d" \
  -H "anthropic-version: 2026-10-21" \
  -H "x-api-key: $ANTHROPIC_ADMIN_KEY"
```

If the company ever starts a new integration, the recommended choice is the Usage and Cost Analytics API, which is in beta.